A product marketer learns about a rival's moves weeks late, and the comparison sheets her sales colleagues rely on are out of date. She looks for a way to hand this watching and updating to AI agents. For marketing, monday.com has mapped a competitive intelligence use case with two agents. The Competitive Intelligence Agent monitors competitors, detects and categorizes signals, and sends alerts and weekly briefings. The Battlecard Agent updates battlecards, the sheets sales uses, and notifies sales immediately. Its updates are made on approved signals. Both agents appear among the jobs monday mapped for its agent-first platform in a claude.com article from August 2026.